Farah runs her company's proxy for model traffic. A developer swears his key is valid, yet Claude Code gets `401`, and her logs show the key arriving in a header the proxy never reads.

Claude Code chooses the HTTP header for an LLM gateway credential according to where the credential is set:

| Credential source | Header |
| :- | :- |
| `ANTHROPIC_AUTH_TOKEN` | `Authorization: Bearer` |
| `ANTHROPIC_API_KEY` | `x-api-key` |
| `apiKeyHelper` | Both headers |

A credential in the wrong variable reaches the gateway in a header it doesn't read, and the request fails with `401`. Farah's gateway reads `x-api-key`, so the developer should move his key from `ANTHROPIC_AUTH_TOKEN` to `ANTHROPIC_API_KEY`. The third source, `apiKeyHelper`, is meant for credentials that rotate or come from a vault.